**Removing old reasoning from a Claude API conversation**

*Hey all, my agent's history is piling up with thinking from twenty turns back. Is there a built-in way to drop it, and will it play nicely with my prompt cache?*

The feature you want is thinking block clearing, which removes thinking blocks from earlier turns. Blocks that stay in the context are billed as input tokens, so removing them is one way to control spend on the Claude API.

Two costs come with it. Claude loses the cleared reasoning, so later turns can't draw on it. The prompt cache also misses from the first cleared block onward, meaning that part of the conversation doesn't get the cache read rate. Weigh the tokens removed against the cache hits you give up.